`async def handle(raw: bytes, headers: dict[str, str]) -> tuple[dict[str, str], int]` is the signature of the example Python webhook handler for self-hosted workers in Claude Managed Agents (beta). Its first parameter, `raw`, is the raw request body as bytes, and `headers` holds the request headers. The return value pairs a response body with an HTTP status code. Both inputs feed the signature check on the function's first lines, with `client` being an `anthropic.AsyncAnthropic` instance:

```python
async def handle(raw: bytes, headers: dict[str, str]) -> tuple[dict[str, str], int]:
    try:
        event = client.beta.webhooks.unwrap(raw.decode(), headers=headers)
    except standardwebhooks.WebhookVerificationError:
        return {"error": "signature verification failed"}, 401
```